The file `skills/oauth/examples/user-oauth-mysql.md` belongs to the oauth skill of the partner-built Zoom plugin for Claude, kept in Anthropic's knowledge-work-plugins repository on GitHub. Titled "User Oauth Mysql", it contains no implementation of its own and works only as a pointer. It sends readers to the skill's `concepts/oauth-flows.md` and to four official Zoom sample repositories on GitHub for implementation details:

- https://github.com/zoom/oauth-sample-app
- https://github.com/zoom/server-to-server-oauth-token
- https://github.com/zoom/server-to-server-oauth-starter-api
- https://github.com/zoom/user-level-oauth-starter